**Q: I always thought past turns were mine to change, as long as I resend Claude's thinking with them. Still true on Claude Opus 5.6?**

Not reliably. On Claude Opus 5.6, a request can fail with a 400 error if you edit earlier turns of the conversation and then send thinking blocks back. Thinking blocks are the parts of a response that hold the model's thinking, and adaptive thinking is always on for `claude-opus-5-6`.

Two conditions combine here: the earlier turns were changed, and thinking blocks are included in the new request. The Claude Platform guide "Preserved thinking" explains why that combination can be rejected: https://platform.claude.com/docs/en/build-with-claude/preserved-thinking. Read it before porting any code that alters conversation history between calls.